**Q: I don't want to sit in a chat window all afternoon. Can I give Claude a job, leave, and check back later?**

Claude Cowork is the Anthropic product built for that pattern. You brief Claude on a task, step away, and come back to the results. Handing the work off does not mean losing control of it, because Claude Cowork is for work that you can steer from anywhere.

This differs from using Claude as a thinking partner, where you work through a problem together in conversation. With Claude Cowork, you delegate the task through your brief. Free learning material on Claude Cowork is available at Claude Academy (academy.claude.com).